**High `input_tokens` and no cache activity behind a gateway**

If `usage` shows large `input_tokens` turn after turn with little or no cache activity, while Claude Code reports no error, the LLM gateway may be defeating prompt caching and the conversation is being billed as uncached input. No beta header is involved. Check whether the gateway flattens block-form `system` or message content to plain strings, or alters the markers Claude Code places on `system` blocks and `messages` entries, mid-conversation `role: "system"` entries among them. Those markers, which must pass through unchanged, are named `cache_control`.